**Q: What happens in claude-for-legal's `matter-update` skill when a non-lawyer says no, an attorney hasn't reviewed the settlement acceptance?**

The `matter-update` skill in the litigation-legal plugin of anthropics/claude-for-legal directs Claude to generate a one-page brief that the non-lawyer user can bring to an attorney. It is meant to cover:

- the matter
- the proposed settlement terms: dollar, structural, release scope, confidentiality and non-disparagement
- the exposure at stake
- authority ladder status, with reference to the settlement authority in the plugin's `CLAUDE.md`
- what could go wrong
- what to ask the attorney before accepting

Claude is also told not to log the acceptance, or flip materiality on the basis of acceptance, without an explicit yes.